**The inference profile ID prefix sets the model's location**

An inference profile ID is the model value for a new agent in Claude Managed Agents on Amazon Bedrock (beta), for example `us.anthropic.claude-sonnet-5-5` in a US region. Its prefix, such as `us.`, `eu.` or `global.`, determines where the model runs. The prefix does this job because the inference geo setting isn't available on Amazon Bedrock. Creating the agent also requires an IAM role, which is named in `execution_identity` and is the role that the agent's sessions run as unless a session names another.